**Q: How does upkeep wrap up in the single-agent-loop-kit, and when can we call the plan done? A couple of our rows are staying unchanged.**

Step 5, Upkeep, of Anthropic's single-agent-loop-kit ends with a check-in that covers four items: what was deleted, what the prompt audit (`/claude-api prompt-audit`) proposed, the comparison for the round, and the ownership file that records who owns what. Your unchanged rows don't block completion, provided you explain them in writing. The plan counts as finished when every row either is ticked or has a written reason for staying as it is, so write a reason for each of those rows.